**Why repeated history is cheaper and faster in a Managed Agents session**

An ongoing Claude Managed Agents session carries historical tokens that come up repeatedly as the interaction with the agent continues. The platform caches those repeated tokens, so the session takes less time to process and costs less. A developer gets this as part of the session itself, since it is a built-in feature. Its name is prompt caching.